# How to send a bearer token through a secret reference on a Linux VM

A secret reference keeps a credential's value on the self-hosted Agent Proxy's side, and claude.ai stores only `secret:<id>`. These steps assume `/etc/agent-proxy/secrets/example-api-token` already holds the whole header value: `Bearer ` followed by the token.

**1. Describe the secret.** Write this entry in `secrets.yaml`. The top-level key is the id, which allows up to 256 letters, digits, `.`, `_` and `-`.

```yaml
example-api-token:
  material: file:/etc/agent-proxy/secrets/example-api-token
  allowed_hosts: [api.example.com]
```

**2. Install the file.** Mode 640 with owner `root:agent-proxy` lets the proxy's account read it without being able to change it.

```bash
sudo install -m 640 -o root -g agent-proxy secrets.yaml /etc/agent-proxy/secrets.yaml
```

Set `SELF_HOSTED_AGENT_PROXY_SECRETS_FILE` to that path in the proxy's systemd unit, restart the proxy, and confirm that `/readyz` answers 200.

**3. Save the reference.** This step needs organization-wide permission to manage Claude Tag, the Slack integration, and permission for one channel falls short. The checkbox used here appears only to people who can manage the whole organization. In a Claude Tag bundle that applies to your runners' sessions, add a custom connector, set **Credential type** to **Bearer**, and select **Use secret references from your self-hosted agent proxy**. Leave the header name as `Authorization` and enter `example-api-token` in the **Secret reference** column, which the form stores as `secret:example-api-token`. Put `api.example.com` in **Allowed websites**, because the host has to be there as well as in `allowed_hosts`.

**4. Test it.** References work only for sessions through a self-hosted Agent Proxy. Start a new session on one of your runners and send this prompt, replacing `<path>` with a read-only path that answers 401 without the token:

```text
Run curl -sS -o /dev/null -w '%{http_code}\n' https://api.example.com/<path> and tell me what it prints.
```

A 200 confirms the token. On a 401, inspect the stored value, its `Bearer ` prefix and **Allowed websites**.